While choosing a model for a vulnerability-triage tool, a security engineer notices two new names and wonders whether she is missing out by being able to call only one of them.

The two models, Claude Fable 5.2 and Claude Mythos 5.2, have the same capabilities. They differ in who may use them. Every customer on the Claude API can call Claude Fable 5.2 with the ID `claude-fable-5-2`. Claude Mythos 5.2, with the ID `claude-mythos-5-2`, is offered to organizations that have been verified through Anthropic's verification programs, and the Cyber Verification Program is one example of those.

If her company has no such verification, she can build the tool on `claude-fable-5-2` today. If it has been verified through one of the programs, `claude-mythos-5-2` is an option as well.